Growth lead Henrik notices that onboarding in his company's AI desktop app has an extra step: before a local Model Context Protocol (MCP) server is installed, users must read a command and approve it. He proposes removing the step to make setup smoother.

SEP-1024, the MCP proposal created on 2025-07-22, weighed this trade-off and made the consent dialog mandatory for clients with one-click local server configuration. Its rationale presents the requirement as a balance between security and usability. It openly accepts that the dialog adds friction to configuring an MCP server, and justifies that cost because the dialog prevents potential breaches from silent command execution, where a client runs embedded commands with no user review. Removing the step would break the SEP-1024 requirement, so Henrik should look for onboarding gains elsewhere in the flow.